At a medical device company on Claude Enterprise, a developer starts a long Claude Code job in the cloud just before lunch. Minutes later the Primary Owner applies the organization setting for companies that handle protected health information under a Business Associate Agreement with Anthropic. The security analyst on duty wonders whether the job was cut off and whether it lost its internet access.

The setting is the unified HIPAA configuration, and it doesn't end work in progress. Sessions and scheduled runs that started before it was applied, or just after, aren't stopped. They can also keep their earlier network access. This holds even though applying the configuration turns network egress off for the organization unless an Owner's acceptance of its terms is on record. The analyst should therefore assume the lunchtime session may still be running with the network access it began with.